A 404 error on the continue request after restarting a Claude API message thread from a summary can come from a misplaced block. The API might answer a badly shaped request normally and skip storing it, which leaves nothing to continue from. To avoid this with beta threshold compaction (the `compact_20260112` edit, which summarizes context at a token trigger), open the message list with an `assistant` message carrying the `compaction` block, with nothing ahead of it. If the request's last message is from the `assistant`, it may hold the `compaction` block and nothing else.